Several people and a couple of automated jobs grant workspace access at Ravi's edtech startup. He keeps a shared note where everyone is supposed to write down who added which service account, and the note is always out of date.

The Claude API records this in the membership itself. The `ServiceAccountWorkspaceMember` object, which the Add Workspace To Service Account endpoint (`POST /v1/organizations/service_accounts/{service_account_id}/workspaces`) returns, has a field named `created_by_actor_id`. It holds the tagged ID of the actor who created the membership. The ID has the form `user_...` or `svac_...`, the latter being the tag that service account IDs carry.

Ravi changes the team's provisioning script to store this field from each response in place of the note. The field is a string or null, so the script also handles a response with no creator ID.